Version 6.7.2 of Zoom's Meeting SDK package for React Native was examined as a local archive, and that analysis is one of the primary sources behind a skill for Claude. Two of the others are Zoom publications: the developer docs for the React Native Meeting SDK and the React Native modules reference. The skill built on this material is the React Native Meeting SDK skill, kept under `skills/meeting-sdk/react-native` in the partner-built Zoom plugin of the GitHub repository anthropics/knowledge-work-plugins.